So that research findings can be cited, the research agent in Anthropic's claude-agent-sdk-demos repository asks that source URLs be included with them. The findings are also to be stored under clear, descriptive filenames. These rules appear in the Output Requirements step of the demo's `/research` slash command, which gives the place to save them as `files/research_notes/`.